**Textbook passage: length and time as cost drivers in a resumed turn**

A turn that uses Resumable Messages (beta, header `resumption-2026-10-08`) can pause and continue through resuming requests. Its cost depends on two things that a single short request rarely raises: how much output has accumulated, and how long the response has been running.

*Accumulated output.* Generated text is counted toward `output_tokens` once and never again. It returns on the input side, however, because the earlier output that the model sees on a resuming request is billed as input. The prompt therefore grows with the turn, and the growth has two possible consequences. On some models, the earlier output can trigger long context pricing. Separately, when prompt caching is in use, the added output can leave the most recent cache write outside the lookback window, and the request then makes another cache write.

*Elapsed time.* A prompt cache with a 5-minute lifetime may not outlast a long response. If it expires while the response is still running, the resuming request writes the prompt to the cache again.

| Driver | Mechanism | Billing effect |
|---|---|---|
| Length | The model sees earlier output | Billed as input |
| Length | The prompt becomes large | Long context pricing on some models |
| Length | The last cache write leaves the lookback window | Another cache write |
| Time | The 5-minute cache expires | The prompt is written to the cache again |

The last two rows both end in a repeated cache write, but their causes differ: one comes from added output and the other from expiry.